**`GET /v2/users/me/meetings` in the Zoom plugin's meeting-lifecycle example**

`GET https://api.zoom.us/v2/users/me/meetings` is the Zoom REST API call that the meeting-lifecycle example uses to list a user's meetings. The example is part of the rest-api skill of the partner-built Zoom plugin in anthropics/knowledge-work-plugins. Its curl version adds two query parameters, `type=scheduled` and `page_size=30`, and authenticates with an `Authorization` header carrying a Bearer token, where `ACCESS_TOKEN` stands in for the real token.

```bash
curl "https://api.zoom.us/v2/users/me/meetings?type=scheduled&page_size=30" \
  -H "Authorization: Bearer ACCESS_TOKEN"
```